**`PreToolUse` callback timeouts (Claude Agent SDK)**

A `PreToolUse` hook runs before a tool call, and when its callback exceeds the timeout in the Claude Agent SDK, Claude Code blocks that call. The message Claude receives depends on the other hooks. If each of them returned nothing or only an `allow` decision, Claude Code tells Claude that the hook didn't respond before its timeout, and the turn continues. If one of them already denied the call, Claude still gets that hook's reason, and the timeout text can follow it.